**I need a reminder that's relevant for one turn only, but deleting it afterwards invalidates Claude's thinking. What are my options, with and without betas?**

Preserved thinking on the Claude API needs the history before a replayed thinking block to stay unchanged, so the reminder has to be append-only. Two forms work.

With the beta, append a turn-scoped system message carrying `clear_at: "next_user_message"` after the tool results. Without the beta, put a text block after the `tool_result` blocks.

In both forms, every earlier copy of the reminder stays where it was sent; you never remove one on a later request. One model-specific warning applies: on Claude Sonnet 5.5, don't send either form after every tool result.